Legacy ZDR appears in the data handling terms for Claude Managed Agents outcomes as part of one narrow exception. Outcomes, a beta feature that has an agent revise its work until a grader finds the rubric met, are not eligible for zero data retention (ZDR). The exception has two parts that go together: the Managed Agents are self-hosted, and they are under Legacy ZDR. An outcome-oriented session that does not fit that description has no zero data retention.